A comic-book retailer prototypes its back-issue search agent on Docker Compose and plans to run production on Kubernetes. Both use self-hosted Claude Managed Agents with the `gateway` provider, and both name the same variable for the model gateway's key:

```yaml
inference:
  credentials:
    supplier: env
    env: { var: LLM_GATEWAY_KEY }
```

The developer assumes one delivery routine covers both installs, but the variable reaches the server by different routes. In the Compose stack, you pass the variable to the server yourself. If that changes `.env` or `docker-compose.yml`, run `docker compose up -d`, because a restart doesn't reread them.

On Kubernetes, you store the key as `LLM_GATEWAY_KEY` in the `cma-server-upstream` Secret, and the server chart passes the variable to the servers. Do that before `helm install` or `helm upgrade`. The Secret has another name when the server values file sets `earlierNames: true`.